**What the tear-sheet component functions eliminate**

The component functions in the S&P Global tear-sheet skill (anthropics/financial-services) are docx-js helpers meant to remove five Word formatting faults. Enforcing `ShadingType.CLEAR` everywhere prevents black-background tables. Putting `border.bottom` on the header paragraph itself prevents separate horizontal-rule paragraphs under section headers. Enforcing `borders: none` prevents bordered key-value tables in the header. Using only the `•` character prevents inconsistent bullets, and a supplied footer structure prevents missing footers.

```javascript
shading: { type: ShadingType.CLEAR, color: "auto", fill: fill },
```